**Claude Opus 5 thinks by default**

Claude Opus 5 runs adaptive thinking whenever a Messages API body has no `thinking` field. The omission is equivalent to writing:

```json
"thinking": {"type": "adaptive"}
```

Claude Opus 4.7 and Claude Opus 4.8 read the same omission the opposite way and do no thinking. Code migrated from either of them to Opus 5 therefore changes behavior even though its body, apart from the model name, is untouched.